# Four mistaken assumptions about optimizing Claude API spend

In Claude API cost work, a lever is one change that might lower spend. Free wins, such as prompt caching or batch processing, cut cost without cutting quality. Tradeoffs (effort, budgets, model choice) give up intelligence for savings.

**"Start with whatever saves the most."** Ranking by expected savings answers two questions: which levers make the shortlist, and how the eval budget is divided. Application follows a different order, running from free wins through effort and budgets to the model, so the largest saving may wait until the end. A project that has an eval and runs a hillclimb loop against it is the exception, since it explores model and effort combinations early.

**"Every technique should help a little."** Anthropic's cost-optimization cookbook found otherwise in its worked example, where most levers were dropped. The tool schemas were too small for tool search, the loops too short for context editing or compaction, and no numeric work existed for code execution. The levers that came closest on cost each gave back a correct answer. Profiling the workload first shows where the money actually goes.

**"I read a few answers and lower effort looks fine."** A manual before/after look at a handful of real answers can gate a free win and never a tradeoff. A tradeoff on a path without eval coverage stays a proposal, whereas a free win on that path may be applied and measured on cost only.

**"We need fifty cases before deciding anything."** Around fifty cases with at least five trials per configuration is the published bar for the production cutover. A single lever can be kept or reverted on roughly 20-30 frozen real requests with repeated trials. A one-case swing justifies neither outcome.